A sales manager tells the help desk that she tried to bring Claude's note-taker into her afternoon call and was turned away. Oleg, who handles the ticket, needs to know why before he replies.

The Compliance API activity feed records a `meeting_assistant_access_failed` activity whenever a request to start or stop the Claude Meetings assistant was refused. Oleg queries for it:

```
GET /v1/compliance/activities?activity_types[]=meeting_assistant_access_failed
```

Each record includes `actor` and a `reason` field stating why the request was refused. The value is one of `external_attendees`, `feature_disabled`, `not_authorized`, `restricted_org`, `unspecified` or `unverifiable`. Because the activity covers refused stop requests as well as refused starts, Oleg matches the record to the manager's attempt using `actor` and the optional `created_at` timestamp, then bases his reply on `reason`.